**Claude Academy's example prompt for comparing vendors**

Claude Academy's sample prompt for a vendor comparison concerns three payroll providers. It gives the deadline ("need to decide by Friday") and the audience, a CFO who will see the results. It lists five dimensions for Claude to extract and compare: base monthly costs and fees, onboarding timelines, contract lengths and terms, key feature differences, and support options. The prompt also asks Claude to flag hidden fees, concerning contract terms and major feature gaps.